An operations engineer wants to change where in a request a stored key gets inserted, without replacing the key or shipping a new build. In the road trip planner quickstart (Claude Managed Agents), each vault credential has an `injection_location` field that controls where its placeholder may be swapped for the real value. One `ant` CLI update changes it on the live credential, with no secret rotation and no redeploy. The vault ID is in `claude-lock.json`, and the vault lists its credentials:

```bash
vault=$(jq -r '.resources["./vaults/roadtrip-planner.yaml"].id' claude-lock.json)
nps=$(ant beta:vaults:credentials list --vault-id "$vault" --format jsonl | jq -r 'select(.auth.secret_name == "NATIONAL_PARK_SERVICE_API_KEY").id')
ant beta:vaults:credentials update \
  --vault-id "$vault" \
  --credential-id "$nps" \
  --auth '{type: environment_variable, injection_location: {header: false, body: true}}'
```

This particular flip turns header injection off, so the National Park Service, which accepts its key only in a header, rejects the next call.